Leila leads a small engineering team and has two jobs left before Friday. She is hiring a backend developer and has lost track of which candidates have moved forward. She also promised one of her engineers that she would write down a new quarterly objective and revise a checkpoint on an older one.

Her company uses BambooHR, and connecting it to Claude through the BambooHR listing in the Claude marketplace handles both jobs. Claude can review applicants and where they sit in the hiring pipeline, and it can create or update goals and milestones. Leila asks Claude to go through the applicants for the developer opening and say where each one stands. She then asks it to create the new goal and update the milestone on the existing one.